**Q: I'm on Claude Code 2.1.0, and I assumed I still had to approve a permission prompt every time plan mode starts. Is that right?**

No. Claude Code 2.1.0 removed the permission prompt for entering plan mode, so from that release users can enter plan mode without approval. Version 2.1.0 also added a `/plan` command as a shortcut for enabling plan mode directly from the prompt.

Another change in 2.1.0 affects how interruptions look. The "Interrupted" message used to appear in red, and this release changed its color to grey so that it would look less alarming.